Writing a model's default effort into a Claude API request costs nothing in prompt caching, because the API treats it the same as an omitted value. Varying settings is what hurts. On all models, a request with thinking on followed by one with thinking off, or the reverse, invalidates the messages cache. A different top-level `output_config.effort` value counts like a thinking parameter change, which is why both are best pinned per route.